In a spreadsheet inherited from a former colleague, a museum's web developer finds the discount and surcharge figures used to forecast the cost of generating audio-guide scripts with the Claude API. Nobody remembers when the cells were last updated, and a budget request depends on them.

Those cells hold pricing multipliers, and they can change. Cache write rates have been quoted as 1.25x base input for the default duration and 2x for the 1-hour duration, and the batch discount as 50% of standard-tier spend. Such figures are current only as of when they were written down.

Before computing any savings ceiling, meaning the most that one lever could save on the workload, he should confirm each multiplier against Anthropic's current Pricing page. Where the page differs from the spreadsheet, the page wins. The cache-read rate needs a lookup as well, because it differs by model.